**I want to clear out what Claude remembers from my general chats. Reset memory leaves my projects alone, and I can undo it if I regret it, correct?**

Neither assumption holds. Reset memory permanently deletes all of Claude's memories, and that includes project memories. Once you select the option and click "Reset memory," the action cannot be undone. If you re-enable memory afterwards, you start from scratch and Claude doesn't have its previous memory.

The option appears when you click the Generate memory from chats toggle in Settings > Your Claude (Settings > Memory in the older layout). For something less drastic, choose Pause memory, which keeps existing memory without using it, or review and edit your memory in Settings.